**Runbook entry: streamed strict tool calls stall, break off or fail on Claude Opus 5.6**

Applies to services that stream Claude API responses from `claude-opus-5-6` with strict tool use (custom tools with `strict: true`) or structured outputs (schema-bound JSON).

**Symptom: the client drops the connection mid-response.**
Compare the idle timeout with 30 seconds. Claude Opus 5.6 sends this output in larger pieces, and gaps of up to 30 seconds between events can occur. Raise any timeout shorter than that.

**Symptom: the stream closes with an `error` event partway through a tool call.**
Look for the call's `content_block_stop` event. Without it the call is unfinished. Throw it away: it must not be executed, and it must not go back to the API in the next request.

**Symptom: a tool ran from a response that should not have been used.**
The handler probably acted on content before inspecting the stop reason. Gate on that value first. Tool calls are run only when it is `tool_use`, and a JSON output is used only when it is `end_turn`.

**Symptom: `max_tokens` seems tight although the visible output is short.**
The returned output understates consumption, because a response can use more output tokens than it returns. Estimate the expected output with thinking included and allow roughly twice that. For an expected 4,000 tokens, set about 8,000. The field is `maxTokens` in Java and PHP and `MaxTokens` in C# and Go.

**Symptom: 429 or 529 errors on requests with a JSON output schema.**
The API can return these statuses when it compiles the schema. Confirm that the retry policy covers both codes.